**The life of a session: cost, signals and what remains afterward**

A session in Claude Managed Agents (beta) needs attention at three points: before it starts, when it stops working, and after it is no longer useful.

*Before it starts*, the concern is cost. Sessions and deployments both accept a `budget` (`Budget` in the C# and Go SDKs), and each one should have a cap that reflects what you expect a run to cost. Amounts are expressed in cents. A cap of $5 is therefore written "500", and writing "5" would allow five cents.

*When it stops working*, the concern is noticing. Webhooks can carry an alert for three events that deserve one: the session goes idle, it reaches its budget, or it terminates. An idle alert should be followed by a check of why the session went idle. Teams that want a closer look can add an offline review, a scheduled job they run themselves that reads the events of each idle or terminated session. This review is optional.

*Afterward*, the concern is retention. A session is a stateful resource, and its transcript persists until you delete it. Managed Agents is not eligible for zero data retention (ZDR); the one exception is self-hosted Managed Agents under Legacy ZDR. The recommended practice has two parts. Copy the events you want to keep into your own logs, and delete the sessions you no longer need.